Going from datasets made on different systems to one integrated representation takes four stages in Anthropic's bio-research plugin: data preparation, selection of highly variable genes (HVGs), model setup and training, and extraction of representations. Each stage comes with Python code that uses scanpy or scvi-tools. The scvi-tools skill's reference file `batch_correction_sysvi.md` calls this sequence the "Basic sysVI Workflow".